**We want our Claude eval's judge to run on every pull request. Does judging require the most expensive model?**

Not necessarily. `claude-haiku-5-5` is cheap and fast enough to run on every PR. `claude-sonnet-5-6` is the balanced middle option. `claude-opus-5-6` is worth its cost when your quality criteria are nuanced enough that a weaker judge would miss the point. The same three choices apply whether the judge scores one output against a rubric (pointwise) or picks between two outputs (pairwise).

One constraint holds whichever you choose: avoid using the exact model under test as its own judge. If the app being evaluated runs on `claude-haiku-5-5`, for instance, have a different model do the grading.